At a solar installer, Claude pulls inverter readings using a login stored for the whole Slack workspace. A developer then adds an explicit permission for the same requests and wonders whether the login will still ride along.

Usually it will. In Claude Tag (API in beta, Claude Enterprise organizations only), the stored login is a Bundle credential and the permission is an allow entry. A request that an allow entry lets through normally still receives a matching credential, even one from a wider level.

Some channels behave differently. One with channel-only access can't use credentials from its workspace or any wider level, so there the request can leave without the credential. Because a matching credential already lets a request through, the safer setup is to skip the allow entry for requests that a credential already matches.